**We rely on prompt caching with the Claude API. How do I stop tool result clearing from busting the cache just to free a handful of tokens?**

Set `clear_at_least` on the `clear_tool_uses_20250919` strategy, which belongs to context editing (beta, header `context-management-2025-06-27`). Clearing tool results invalidates cached prompt prefixes and incurs cache write costs, so a tiny edit may not pay for itself.

The option names a minimum number of tokens that each activation must remove. It acts as a gate: when the API cannot clear at least that amount, it skips the strategy entirely. No minimum applies unless you set one. Here is a Python value that demands 5,000 tokens:

```python
context_management = {
    "edits": [
        {
            "type": "clear_tool_uses_20250919",
            "trigger": {"type": "input_tokens", "value": 30000},
            "clear_at_least": {"type": "input_tokens", "value": 5000},
        }
    ]
}
```